MCP and tool configuration is encrypted with the customer's key when customer-managed encryption keys (CMEK) are in use on Claude Platform. The key also covers what these tools and features store at rest: web search, web fetch, code execution, bash, text editor, computer use, browser use, and structured outputs, along with three betas, namely MCP connector, advisor tool, and context management. Structured outputs are turned off for Claude Fable and Claude Mythos models in CMEK organizations.